Writing setup notes for his Claude Code plugin, Anders has a single line: turn the plugin on from claude.ai. His plugin relies on another one, `secrets-vault`, through a dependency entry that names a marketplace, and the notes never mention it.

They should. An author who tells users to turn a plugin on from claude.ai should also tell them to turn the dependency on there, or to install it from its marketplace. A plugin turned on for a claude.ai account loads in Claude Code as `<name>@synced`, and either route can meet its dependency entry as long as the dependency is enabled.

One mix doesn't work. A claude.ai plugin meets the entry only when the dependent plugin also loads from claude.ai. If a user installs Anders's plugin from a marketplace and has `secrets-vault` turned on only at claude.ai, that copy doesn't meet the entry.